**I have a big backlog of support tickets to classify with Claude through our Google Cloud project. What's there for high-volume, repetitive jobs?**

Claude Models on Google Cloud (Anthropic managed) supports batch processing, token counting, fast mode, and prompt caching, none of which is marked beta. For a ticket backlog, batch processing and prompt caching are the natural ones to look at first. Prompt caching on this offering covers both durations, 5 minutes (the default) and 1 hour. It also covers automatic caching, explicit cache breakpoints, and cache diagnostics. Before you design the job around one of these features, confirm that your chosen Claude model supports it by reading the **Availability** section of the feature's page.